**Quick check: Profound's Claude plugin exposes just two tools, one for searching and one for executing. Right?**

Yes, the Claude marketplace listing for the Profound plugin shows two entries under its Tools heading, and their exact names are `search_docs` and `execute`. The listing gives only those names, without describing parameters or what each one returns. It does describe what the plugin as a whole offers: access to your Profound visibility, citation and AI bot traffic data directly from Claude, along with building automated reports, alerts and other workflows for marketing data.